**Exec form for a single `.exe` hook in Claude Code on Windows**

Exec form is the Claude Code hook layout that puts the program in `command` and its arguments in `args`, so the program starts with no shell. On Windows without Git Bash, it is the fix for a hook that runs one `.exe`, though not for a `.cmd` or `.bat` file. Pair it with `"onFailure": "block"` (v2.1.295 or later); otherwise the call can go ahead when the program fails, is missing, or times out. This program takes no arguments, so `args` is empty:

```json
{
  "type": "command",
  "command": "C:\\Tools\\guard.exe",
  "args": [],
  "onFailure": "block"
}
```